A game studio runs an overnight agent that clicks through a level editor looking for broken menus. To cut costs, the developer turned on a feature that clears old tool outputs, and he assumed this also removed any ceiling on run length.

That feature is tool result clearing, and it solves only one of his two problems with Claude's computer use tool. It saves tokens, and it does so without invalidating Claude's thinking. Cleared screenshots, however, still count toward the API's limits on image count and request size.

He can keep tool result clearing for the token savings, but he needs a second measure to shorten the history before those limits arrive. On a model with preserved thinking, that measure is on-demand compaction, in beta. On other models, it is pruning, which means removing older screenshots from the history.